# Building a token dashboard for automatically resumed turns

A team meters its Claude SDK traffic after enabling Resumable Messages, a beta feature (header `resumption-2026-10-08`) whose `resumption` parameter the SDK accepts in its beta Messages methods. They turned on automatic resuming so that the tool runner and the thread helper continue paused turns themselves. Without it, a tool runner halts at `max_tokens` or the server timeout.

**Reading the numbers.** One automatically resumed call can hide several requests, and `usage` already totals the turn. The exception is a turn served by more than one model. There, `usage` describes the last model only, and `usage.iterations` accounts for all of them. A dashboard that charts `usage` alone undercounts those turns.

**Classifying outcomes.** Besides finished turns, two unfinished results need their own categories:

- *Returned as it stands.* The turn hit the limit the team set, or it had no token. Any incomplete block appears in `incomplete_content`, and `content` may be empty.
- *Failed while resuming.* A resuming request failed, and the call returned that error without a token. The application has to start the turn over.

**Separating traffic the SDK won't resume.** Three request types fall outside automatic resuming and should be tagged differently:

1. Token counting.
2. The Message Batches API.
3. Requests that set `thread` directly (`Thread` in the C# and Go SDKs) instead of going through the thread helper.

For the third type, a pause reaches the application's own code, which must send the token back itself.